Once Wix Stores has been confirmed, a merchant may want a diagnosis of a product, category, gallery or storefront page, or a review with a limited scope. The Claude plugin WiX Stores Sales & CRO - Automations.app includes a skill for this, which examines one exact page and puts evidence-backed experiments for sales and signups in ranked order. That skill is called `wix-stores-audit`.